**Four misconceptions about Claude Workload Identity Federation on Kubernetes**

Workload Identity Federation (WIF) lets a pod authenticate to the Claude API with a JWT signed by its cluster.

**"It only works on the big cloud providers."** Projected service account tokens, with the API server as OIDC issuer, belong to Kubernetes itself, and every distribution uses them. AWS EKS, Google Cloud GKE and Azure AKS have a provider-managed issuer URL. Other distributions and managed providers follow the general Kubernetes setup with whatever issuer URL the cluster reports; clusters running SPIRE use the WIF with SPIFFE setup.

**"The cluster has to be exposed to the internet."** Anthropic needs the JWKS (the cluster's public signing keys), and there are two ways to supply it. A publicly reachable issuer uses `"jwks": {"type": "discovery"}`, which requires the JWKS endpoint to be reachable from the public internet over HTTPS on port 443. An unreachable issuer uses `"type": "inline"` with pasted keys, which you must update when the cluster rotates its signing key.

**"An internal `issuer_url` will fail because Anthropic can't connect to it."** In `inline` mode Anthropic never tries to reach that URL and only compares it with the token's `iss` claim. This registration is valid:

```json
{
  "name": "onprem-k8s",
  "issuer_url": "https://kubernetes.default.svc.cluster.local",
  "jwks": {
    "type": "inline",
    "keys": [{ "kty": "RSA", "kid": "...", "n": "...", "e": "AQAB" }]
  }
}
```

**"A namespace wildcard is a harmless shortcut."** Token subjects follow `system:serviceaccount:<namespace>:<service-account>`. A federation rule, which decides the tokens that are accepted, should pin the full subject and the audience: `"subject_prefix": "system:serviceaccount:inference:inference-worker"` with `"audience": "https://api.anthropic.com"`. Writing `system:serviceaccount:inference:*` makes it a prefix match, which is right only when every service account in `inference` should map to the same Anthropic service account.